The LaunchDarkly plugin is an entry in the Claude plugin marketplace. Its listing describes it as "LaunchDarkly agent skills and MCP servers for feature flag management, AgentControl, and metrics." AgentControl is the part concerned with configs for AI agents, including the models and prompts tried as variations. The feature flag work covers creating flags, managing rollouts and removing finished flags, and the metrics work covers choosing and creating metrics for experiments or rollouts.